**I'm calling the Claude API from Rust and went looking for the effort level on `ThinkingConfigAdaptive`, since I assumed it belongs with thinking. Where do I set it?**

Effort goes in the output config. In the Rust SDK (the `anthropic` crate, currently in beta), you build an `OutputConfig`, give it an `EffortLevel`, and hand it to the `.output_config()` setter on your request params. Import both types from `anthropic::types::messages`:

```rust
use anthropic::types::messages::{EffortLevel, MessageCreateParams, MessageParam, OutputConfig};

let params = MessageCreateParams::new("claude-opus-5-6", [MessageParam::user("Hello")], 16000)
    .output_config(OutputConfig::new().effort(EffortLevel::High));
```

To use adaptive thinking as well, chain `.thinking(...)` and `.output_config(...)` on the same `params`. They are separate setters. Confirm which effort settings your model accepts before you choose a level.